**Q: Shouldn't the summarization call get its own "you are a summarizer" system prompt?**

The traditional compaction example in the Claude Cookbook recipe "Session memory compaction" (Python, Anthropic SDK) avoids that. Its `compact()` method reuses the main chat's system prompt so that the summary request shares the prompt cache, and the summarization instructions arrive as a final user message:

```python
response = client.messages.create(
    model=MODEL,
    max_tokens=5000,
    system=self.system_message,  # Same as main chat for cache sharing
    messages=add_cache_control(self.messages)
    + [{"role": "user", "content": SESSION_MEMORY_PROMPT}],
)
```

Here `MODEL` is `"claude-sonnet-4-6"`, and `SESSION_MEMORY_PROMPT` is the recipe's prompt requesting a structured summary. The recipe's helper `add_cache_control()` places `cache_control` of type `ephemeral` on the last user message of the existing history. Prompt caching requires the message prefix structure to be identical between requests.